**Where the agent toolset's default settings appear in Terraform**

The default enabled flag and default execution permission policy of an agent's `agent_toolset_20260401` toolset are reported as a pair of read-only attributes. One is the Boolean `enabled`; the other is `permission_policy`, a nested set of attributes. When listing Claude Managed Agents with the public-beta Anthropic Terraform provider, the `anthropic_beta_agents` data source returns this pair in the block named `default_config`.

```
items.tools.agent_toolset_20260401.default_config.enabled
items.tools.agent_toolset_20260401.default_config.permission_policy
```